A repository maintainer commits an `env` block to his project's Claude Code settings, and his sessions are suddenly refused. His company runs Claude Code self-hosted environments (public beta, Team and Enterprise plans) with `--confine-repo-settings` set to `enforce`, so the runner's repo-settings guard refuses sessions with violations.

The guard scans each repository's committed settings for:

* A grant that resolves outside that session's own workspace: an `additionalDirectories` entry, an `Edit`, `Write`, or `NotebookEdit` rule in `permissions.allow`, or a `sandbox.filesystem.allowWrite` or `allowRead` entry
* A non-empty `env` block
* An operator-posture override such as `sandbox.enabled: false`

Removing his `env` entries from the committed settings clears that violation. The guard doesn't cover other repository configuration, such as hooks, `.mcp.json`, or Bash rules, so passing the scan says nothing about those.